An event-planning agent gathers venue quotes in a slow background job while Claude works through calendar lookups. An organizer types a question, the app forwards it alongside the lookup results, and no answer shows up in the chat.

This is a known gap with async tools on the Claude API. When a user writes while the application is holding a call to the wait tool, Anthropic recommends adding text to that call's answer that tells Claude to reply or make the needed tool call instead of waiting again. Here Claude was calling other tools, so there was no wait call to answer. The text had no place to go, and in that situation Claude's reply often doesn't reach the application.

If the organizer's message can wait, the app should keep it queued until Claude calls only `wait` or ends its turn, and send it then.